The influence toggle, on the interactive regression canvas that Claude builds in the Claude Academy example for Claude.ai, draws a halo around whichever point the fitted line depends on most. That dependence is a different question from how far off the line the point is. A user can confirm this by dragging a point to the edge of the scatter: its halo grows even when the point sits right on the line.